A command-line tool for cycling coaches lists which Claude models can run power-meter calculations in a sandbox. Its author searched the Models API response for a likely name, picked the top-level `capabilities.code_execution`, and now doubts the list. He picked the wrong one of two similar fields. To learn whether a model accepts the code execution tool before sending a request, he should read `capabilities.server_tools.code_execution.supported`. The top-level `capabilities.code_execution` answers a narrower question: whether code running in that tool can call the request's other tools, as in programmatic tool calling. The two can differ in practice. Claude Haiku 4.5 (`claude-haiku-4-5-20251001`) supports the code execution tool, yet programmatic tool calling isn't available on it. The coach's calculations need only the tool itself, so the `server_tools` field should drive the list.